**Q: We're on an Enterprise plan, so I assumed the finance Skills like DCF modeling and comps analysis come switched on for everyone. Why don't we have them?**

They aren't generally available. Claude for Financial Services Skills are in research preview, and they are available exclusively to Claude for Financial Services users who sign up on the waitlist. Anthropic reviews that list periodically and grants access to interested users, so signing up doesn't turn the Skills on immediately.

Your plan does help, though. Enterprise plan customers should contact their account manager to receive priority access. Separately, an Owner has to turn on both code execution and Skills for the Enterprise organization before members can see Skills at all.